**GIF is a supported format, so why did the looping GIF from my MCP tool never make it to `claude-opus-5-6`?**

Animation is a separate reason for omission. Claude's MCP connector, with the `mcp-client-2026-11-21` image beta header, can leave out a tool's image when it is animated, even if the file type is one of the four named formats: JPEG, PNG, GIF and WebP.

Other file properties matter too. An image can be dropped when it uses any other format or is very small, and images can be dropped when they are too large or too numerous. In each case a `text` block stands in for the picture and the response carries on. For your tool, return a still frame in one of those four formats, and keep checking each block's `type`, because other causes exist.